Minutes after a recipe-planning app's workspace was linked to its first Amazon S3 bucket, the smoke tests begin returning 503 errors with the code `storage_not_ready`. The developer considers rolling the change back.

This response is expected during the wait, even when setup succeeded. The workspace now uses customer-owned storage, the Enterprise Frontier Safeguards (EFS, beta) feature that keeps Sealed Safety Data in a bucket in your cloud account. When a workspace with no bucket starts to use yours, the change usually takes effect within 10 minutes, though it can take longer.

On Claude Platform, Messages API requests to the workspace can return this 503 in the meantime. Try again in a minute. Keep to test requests with no sensitive data until new objects arrive under `slab/` or `safeguards-data/slab/`, plus 10 more minutes. If none have appeared 4 hours after the change, contact your Anthropic account team.